**Annotated log: reading a paused-compaction loop's debug output**

These lines come from a Python service on `claude-opus-5-6` that uses threshold compaction (beta, Messages API). Its first request per turn sets `"pause_after_compaction": True` in the `compact_20260112` edit, so that recent turns can be reinserted after the summary. The `compaction` block is the content block that holds that summary.

```text
chat A  block=no                 action=append reply
chat B  block=yes  content=set   action=rebuild history, resend
chat C  block=yes  content=None  action=resend full history
```

Chat A did not compact, so the first response was the answer. Chat B received a summary, and the service replaced its list with the block plus the preserved messages before sending again. Chat C got a block with nothing in it, so the history stayed whole for the second request.

The log keys on the block for a reason. When a summary is blocked, `stop_reason` reads `"refusal"`, and a comparison with `"compaction"` would have filed that case under A. The lookup is:

```python
compaction_block = next(
    (block for block in response.content if block.type == "compaction"), None
)
```

Chats B and C share the same resend. It keeps `betas=["compact-2026-01-12"]` and passes `context_management={"edits": [{"type": "compact_20260112"}]}`, now with no pause flag. The `response.content` of that second call is stored as the assistant's final message.

To add sizes to the log, call `client.beta.messages.count_tokens` with that same beta and that same `context_management` value. Record `input_tokens`, the current count, beside `context_management.original_input_tokens`, the original count.